Two members of an acquisitions team request profiles on the same day. One names three rival firms to measure the target against, and the other names none. The S&P Global tear-sheet skill in the anthropics/financial-services repository handles both requests. Comparable companies, or comps, are an optional input, and the skill says they matter for Equity Research, IB/M&A and Corp Dev tear sheets.

For the first request, the skill tells Claude to query financials and multiples explicitly for each company the user provided. The second request relies on S&P Global data instead: Claude uses whatever peer data the tools return, or identifies peers from the company's sector using the competitors tool. A user who has specific peers in mind can therefore list them in the request, and a user who has none still gets peers identified.